# Briefing for product managers: three feature requests and the prompt cache

Prompt caching on the Claude API reduces latency and cost when a prompt begins exactly as a recent one did. Cache diagnostics compares consecutive requests and labels the difference with a `cache_miss_reason.type`. Four labels locate the change: `model_changed`, `system_changed`, `tools_changed` and `messages_changed`, one each for `model`, `system`, `tools` and `messages`. These four include `cache_missed_input_tokens`, an estimate of the lost prefix. The remaining two labels, `previous_message_not_found` and `unavailable`, mean that no comparison was produced.

**"Choose the model per message."** The cache is kept per model. A conversation that moves from `claude-opus-5-6` to `claude-sonnet-5-6` through a router, an A/B test or a fallback reports `model_changed`. Choosing the model when the conversation starts and holding it constant avoids the miss.

**"Tell the assistant the ticket's request ID."** A per-request value such as an ID or a timestamp, placed in the system prompt, is the typical cause of `system_changed`. The feature can still ship: the system prompt remains a byte-stable constant, and the changing value travels in the `user` message being sent.

**"Let users delete an old message, and trim long chats."** Removing, reordering or altering an earlier `messages` entry yields `messages_changed` when model, system and tools are the same. Truncated or edited history is a usual cause, along with assistant turns or `tool_result` blocks that are re-serialized differently on resend. Ordinary new turns are fine, because appending does not count as a divergence. The cache-friendly design treats history as append-only and sends assistant `content` and tool results back verbatim.